The project plan for a hiking-gear comparison site includes a line that reads "apply for higher-speed generation, wait for approval." The site's organization is in the Scale usage tier and writes its buying guides with Claude Mythos 5.2.

That line can be deleted. The feature is fast mode, which gives up to 2.5x higher output tokens per second at premium pricing, and no access request is needed for Claude Fable 5.2, Claude Mythos 5.2 or Claude Opus 5.5. These three models come with a default fast mode rate limit that applies in the Start, Build and Scale usage tiers. The developer sets `speed: "fast"` on the Messages API request for `claude-mythos-5-2` and can view the limit on the Rate limits page in the Claude Console.

The Evaluation tier is the exception. An organization there can use fast mode with these models once it moves to Start, Build or Scale.